After buying two smaller competitors, a tool-lending marketplace owns a PHP catalog, a Ruby messaging app and a Rust search service. One engineer must give all three access to Claude on AWS and hopes that a single Anthropic dependency per project will do.

Each of these languages needs a companion for Claude in Amazon Bedrock (the `bedrock-mantle` endpoint). PHP pairs `anthropic-ai/sdk` with `aws/aws-sdk-php`:

```bash
composer require anthropic-ai/sdk aws/aws-sdk-php
```

Ruby pairs `anthropic` with `aws-sdk-core`, in two `bundle add` commands:

```bash
bundle add anthropic
bundle add aws-sdk-core
```

Rust enables the `bedrock` feature on the `anthropic` crate and adds `tokio` with the features `macros` and `rt-multi-thread`:

```bash
cargo add anthropic --features bedrock
cargo add tokio --features macros,rt-multi-thread
```

In PHP and Ruby the extra piece is an AWS library. In Rust it is a crate feature together with `tokio`.